Tracking every co-browsing session, meaning who took part, in which role, for which case and when, is handled by the application itself in the Zoom plugin's Zoom Cobrowse example in anthropics/knowledge-work-plugins. Each log entry goes to `database.sessions.insert(log)`, with the numeric role turned into text: 1 becomes `'customer'` and any other value becomes `'agent'`. The function that writes these entries is `logCobrowseSession(caseId, userId, role)`.

```javascript
const log = {
  caseId,
  userId,
  role: role === 1 ? 'customer' : 'agent',
  timestamp: new Date(),
  sessionType: 'cobrowse'
};

database.sessions.insert(log);
```